**Q: Scheduled reviewer hits its turn or spend limit. How would I know from the output?**

The run exits non-zero with `REVIEW-RUN-INCOMPLETE`. In the "Build a Scheduled Repository Reviewer" recipe for the Claude Agent SDK, in anthropics/claude-cookbooks, runs are bounded by `max_turns` and `max_budget_usd`, and a narrow catch of `ResultError` produces that exit when a run exceeds a bound. The rest of the output is greppable too. The `VERDICT:` line is printed from the structured reply's own field, and the completion line is printed only after verified success. The recipe calls this design a typed failure path with greppable output.